A site reliability engineer wants the high-memory alarm on her test agent to send out a notification through a messaging topic. In anthropics/riv2025-long-horizon-coding-agent-demo, the archived AWS re:Invent 2025 demo, resources of the AWS CDK stack are changed or added in `lib/claude-code-stack.ts`. The infrastructure README's own example fits her case: it creates an SNS topic for alerts and attaches it to the memory alarm.

```typescript
const alertTopic = new sns.Topic(this, 'AlertTopic', {
  topicName: `${projectName}-${environment}-alerts`,
});

memoryAlarm.addAlarmAction(new cdk.aws_cloudwatch_actions.SnsAction(alertTopic));
```

The topic's name is built from the project name and environment. After saving the file, she follows the same routine as for any change to the stack: run `cdk diff` to preview what will be altered, then run `cdk deploy` to apply it.